A few quoted lines rarely tell the full story. At a museum, the person responsible for a catalog-editing agent reads the excerpts offered as evidence against it and wonders what came earlier in the conversation. Did a curator ask for that change, or did the agent act on something else?

Risk detection in Claude Managed Agents shows its evidence as excerpts under **From the transcript** in an expanded finding, and those excerpts lead to the complete record. The administrator opens an excerpt and clicks **Open session** to read the whole session. With the surrounding exchange in view, he can judge the description under **What Claude found** before he acts on the recommendation under **What to do**.